**Q: The Claude apps gateway is inside our network, so does it simply trust any developer laptop and hand over the provider's API key?**

No. The gateway sits inside your network perimeter, but individual developer laptops aren't treated as trusted. Developers hold short-lived JWTs (JSON Web Tokens) instead of raw upstream keys, and the upstream credential stays on the gateway host. Sign-in has two legs. Between the Claude Code CLI and the gateway, it uses the RFC 8628 device grant. Between the gateway and your identity provider (IdP), the authorization-code exchange runs PKCE (Proof Key for Code Exchange) in the default configuration, which makes an intercepted IdP authorization code useless. PKCE is off only if you set `oidc.use_pkce: false` for an IdP that rejects it.